Reply mode (`reply_mode`) is a Claude Tag setting that stays open to manual change while Claude Tag read-only mode is on. The mode also allows changes to a Claude Tag setting that the Claude Tag API doesn't manage, for two groups: organization owners, and other people who can save that setting on a channel. The Claude Tag API is in beta and available to Claude Enterprise organizations only.